**Q: My books are in MYOB. Am I right that invoice-chase can read what customers owe there but can't send reminders through MYOB itself?**

Yes. According to the invoice-chase skill in Anthropic's Small Business plugin, MYOB is read-only and cannot send reminders. What it provides is per-customer outstanding balances with at-risk flags, plus standard payment terms, covering three financial years of history. Since MYOB can't send, every reminder built from MYOB data takes one of two routes: it goes to the mail connector, or it comes back to you as copy.